An angry operations head at a bakery chain wants a harsh letter sent to the flour supplier over two late deliveries. The company's lawyer knows the chain will still need that supplier next month, yet he has to protect its contractual position.

The `/demand-intake` skill in Anthropic's claude-for-legal litigation-legal plugin first records a tone for each matter: measured, assertive or aggressive. Later, in question 11 of the strategic block asked for material demands, Claude is told to probe the trade-off if the chosen tone is stronger than the facts seem to warrant, or weaker.

The skill says it is worth stating explicitly that "aggressive tone burns the relationship." When the sender wants to keep the business relationship but needs to protect its legal position, `measured` is usually the right call. That describes the bakery's case, and it gives the lawyer a reason to offer the operations head.